Anthropic's commercial products include Claude for Work and the Anthropic API, and they form the scope of the data roles that Anthropic sets out for business customers. In those roles, a Claude for Work customer is the "Controller" of the data its Users submit, and Anthropic is the "Processor" acting on the customer's behalf. Consumer products sit outside this description. Claude Free, Claude Pro and Claude Max are covered separately, and so is Claude Code when it is used from an account on one of those three plans.